**Receiving change notifications from an MCP server**

To hear about changes on a Model Context Protocol (MCP) server, a client following specification revision 2026-07-28 opts in and reads notifications from one long-lived stream, which is the response to a POST. The HTTP GET endpoint and the `resources/subscribe`/`resources/unsubscribe` pair are not the route to this, since that revision replaced them (SEP-2575). The method that took over their job is `subscriptions/listen`.